**Valid values for `disableRemotePreviewScripts`**

`disableRemotePreviewScripts`, the managed setting that keeps the Claude desktop app from running scripts in HTML files opened in SSH or WSL sessions, takes effect only with the JSON Boolean `true`. In `managed-settings.json` on a computer that already receives managed settings, it is written like this:

```json
{
  "disableRemotePreviewScripts": true
}
```

The app ignores every other value. A value that is not a Boolean at all, such as the string `"true"` or the number `1`, is ignored and also logs a warning.